Marcus has inherited a project whose web server, worker and database all start from one file, and one of the three keeps exiting. He wants Claude Code connected to something that can help with these containers.

The file at the center of it is:

```
docker-compose.yml
```

In the MCP reference of the claude-automation-recommender skill, from the claude-code-setup plugin in anthropics/claude-plugins-official, that filename is the detection signal for Docker MCP. This Model Context Protocol server is listed as best for container management. The reference recommends it when a Docker Compose file exists (container orchestration), when a Dockerfile is present (building images), and when containers need debugging (inspecting logs, exec). Marcus qualifies twice: his repository has the Compose file, and the service that keeps exiting is a container debugging case.